**Q: How much time does Blank Metal's lead processor really save? Numbers, please.**

The figures come from Elli Rader, Blank Metal's Chief Revenue Officer, who built the lead processor as a plugin in Claude Cowork. The firm receives anywhere from 3 to 10 leads daily. Handling them manually meant days of research, scoring and data entry. With the plugin, a full day's volume is handled in a couple of hours. Rader told Anthropic that it saves the firm at least a couple of hours a day of lead processing across four people.